An Enterprise Admin Console setup for Claude Desktop 3P can be verified in two places inside the Claude Desktop app. The account menu at the bottom of the sidebar should show the organization's name. **Settings > Privacy** should name the organization's inference provider, the service that receives model requests. When both appear, the setup has worked; if not, it needs troubleshooting.